**Q: Claude Desktop restarted and updated on its own, even though we'd just set `disableAutoUpdates`. Isn't that setting supposed to stop this?**

It stops new downloads, but an update that is already downloaded still installs. In third-party deployments, Claude Desktop v4.23118.0 (2026-11-05) changed downloaded updates on macOS and Windows to install sooner. Claude restarts by itself after ten minutes with no Claude window in use and no task running. If the update had been downloaded before `disableAutoUpdates` took hold, that would explain the restart you saw.